**Will moving off the Claude API shrink my model choices for Managed Agents?**

*I've shipped on several clouds, and partner platforms often trail the first-party service. Before we move our agents to Google Cloud, should I expect a shorter model list or a different release stage?*

Expect neither. The Managed Agents API is listed as Beta, with coverage of all models, on each platform that supports it: the Claude API, Amazon Bedrock, Claude Platform on AWS, and Claude Models on Google Cloud (Anthropic managed). No platform among the four is ahead on status, the Claude API included, since agent configurations are in beta on every model.

Matching status and model coverage don't guarantee identical behavior everywhere. On Amazon Bedrock, some aspects of defining an agent work differently.